**Terraform's role in Claude Tag**

Terraform is a tool that manages systems from configuration files. Applied to Claude Tag (beta, Claude Enterprise organizations only), it routes every change to Claude's behavior in Slack through the review that infrastructure changes already get. Two signs point to it: the rest of your configuration is in Terraform, and you want to read a plan before Claude's settings change. A team that runs its own pipeline should sync settings from version control with the Claude Tag API.